**Who is calling when nobody is at the keyboard?**

A vending-machine operator runs a program that asks Claude to write restocking notes whenever a machine reports low stock. No person starts these calls. During design review, someone asks whose name the program runs under in the company's Claude Console organization, and the draft says "whoever deployed it last".

The organization has an identity made for this case. A service account is an identity for a program instead of a person.

Code acts as a service account in either of two ways: it uses a service account key, or it uses Workload Identity Federation. The developer picks one of these for the restocking program and changes the draft to name the service account as the caller. The Authentication page of the Claude Platform docs covers how to choose the way code calls Claude.